`call_next(request)` is the Python form of the call that moves a request from an Anthropic SDK middleware to the next handler (the following middleware, or the HTTP send for the last one). All eight forms are listed below.

| SDK language | Call |
|---|---|
| Python | `call_next(request)` |
| TypeScript | `next(request)` |
| C# | `next(request, cancellationToken)` |
| Go | `next(req)` |
| Java | `nextClient.execute(request, requestOptions)` |
| PHP | `$next($request)` |
| Ruby | `call_next.call(request)` |
| Rust | `next.run(request)` |

The middleware returns what this call yields, or a replacement response.